A message thread is what the Claude SDK tool runner (beta) uses by default in places where message threads are available. This matters in one rare situation: when Claude's output doesn't match its schema, some streams in a thread end with an API error. The runner, which executes tools and manages conversation state for you, doesn't require a thread and can be run without one.